**Post-incident review: an empty log search on Claude Models on Google Cloud (Anthropic managed)**

*What happened.* A nightly job submitted far more batches than expected. The on-call engineer searched Cloud Audit Logs, Google Cloud's record of API activity in a project, under the service `claude.googleapis.com`. No batch entries appeared. The only relevant entry showed a teammate opening the Claude Console that afternoon.

*Why the batch calls were missing.* Each API route of Claude Models on Google Cloud (Anthropic managed) is assigned one of two log types. Batches belong to Data Access logs, along with messages, files, skills, models, and Claude Managed Agents resources such as credential vaults. Data Access logs start switched off, and nobody had enabled them.

*Why the Console entry was there.* Opening the Claude Console is written to Admin Activity logs, which are always on. That type also covers the encryption key routes and some other organization-level routes that are absent from the IAM permissions page.

*What the entry could not tell us.* Cloud Audit Logs covers only requests that pass through `claude.googleapis.com`, so it can miss what a person does after the Console opens. Changes made there are recorded in the Activity Feed of the Compliance API, which has to be turned on.

*Actions.*

1. Enable Data Access logs for `claude.googleapis.com` in the project's audit log settings. Tick every Data Access log type, since routes differ in the type they use.
2. Turn on the Compliance API and read its Activity Feed for Console changes.
3. Have the nightly job store the `request-id` header, which successful responses from this offering carry.